**Q: My Claude Code workflow runs perfectly when I use it by hand, MCP server and all. The same prompt through `claude -p` in our CI pipeline behaves differently. I thought `-p` was just the normal session minus the UI?**

It isn't quite the same. The `-p` flag puts Claude Code in non-interactive mode, and two things change there. First, an MCP server (a connector to an external tool such as GitHub or Slack) that relies on OAuth can't show you a sign-in prompt. Second, the approvals you granted during interactive sessions don't carry over to the run.

For CI and other non-interactive use, prefer API-key authentication, which Claude Code takes from `ANTHROPIC_API_KEY`, and prefer MCP servers whose tokens are configured through environment variables.